**I've always agreed on a protocol version during initialization in my MCP client. With no handshake, how do the two sides settle on one?**

Negotiation happens inline, on ordinary requests. SEP-2575 ("Make MCP Stateless", created 2025-06-18) lays out this Model Context Protocol flow:

1. The client sends a request with its preferred version in the `MCP-Protocol-Version` header and the `io.modelcontextprotocol/protocolVersion` `_meta` field.
2. A server that supports the version processes the request normally.
3. A server that doesn't support it returns an `UnsupportedProtocolVersionError` containing its list of `supported` versions.
4. The client selects a mutually supported version from that list and retries.

Alternatively, a client MAY call `server/discover` first to learn the supported versions. The proposal is Final and historical, and the current MCP specification is authoritative.